**How do I see which model each of my Claude Managed Agents agents runs on, using Terraform?**

Read `items.model.id` from the `anthropic_beta_agents` data source in the Anthropic Terraform provider (public beta). The `model` attribute is an object that holds the model identifier and its configuration, with four read-only attributes. `id` is the model that powers the agent. `effort` describes how hard Claude works on each inference call, `inference_geo` is the geographic region for inference, and `speed` is the inference speed mode.

```hcl
data "anthropic_beta_agents" "all" {}

output "models" {
  value = { for a in data.anthropic_beta_agents.all.items : a.id => a.model.id }
}
```